During a screen share, a mechanic-turned-developer at a bike-repair booking service exposes one customer's tokens in a terminal window. He wants the app's access to that Claude account gone without disturbing other customers.

The fix in signing in with Claude is to unlink that customer's sign-in connection, the lasting link between the app and the account. He can do it through the revocation endpoint or in the Claude Console, and it can't be undone. The tokens then stop on different schedules:

| Token | After the connection ends |
| --- | --- |
| Refresh token | Stops working at once |
| Access token | Stops working within a few minutes |
| ID token | Stays valid until it expires, 10 minutes after issue |

He should count the exposed access and ID tokens as usable for that short window. Signing in with Claude is in beta, so behavior can change and it might not suit production use.